Midway through rehearsing a workshop, an instructor's scripted walkthrough halts at `no audit log for sesn_...`, and she wonders which piece she forgot to start.

She is running the `openshell-policy/` demo from Anthropic's `claude-quickstarts` repository. That message means `make audit` is not running, or is not running against this OpenShell gateway. Before `make demo`, the demo needs two setup targets:

```
make openshell-settings && make image
```

The first applies the gateway settings (proposals on, auto-approval off). The second builds the `openshell/` demo's image and then this demo's image on top of it. Three long-running terminals follow, one each for `make dispatcher`, `make reviewer` and `make audit`. Healthy dispatcher output ends with `polling env=env_...`, while the reviewer and the audit collector each print one line and wait.